To show revenue and per-share earnings together, an S&P Global earnings preview gives each its own axis: revenue bars read against the left y-axis and a diluted EPS line reads against the right, across 8 quarters. Profitability gets a separate figure with two lines, one for gross margin % and one for operating margin %, on a percentage axis with 1 decimal place. These are the Revenue & EPS combo chart and the margin trend chart specified in the earnings-preview-beta skill's report template in anthropics/financial-services, where the margin axis ticks are formatted as follows:

```js
ticks: { callback: v => v.toFixed(1) + '%' }
```